A piano teacher wants two relatives to reach the assistant on his Mac by text. He is weighing two approaches: naming them up front, or having the system reply to incoming texters with a code.

The `/imessage:configure` skill in the iMessage plugin for Claude Code (`imessage@claude-plugins-official`) recommends the first: build an allowlist of permitted senders rather than use the `pairing` policy. Its reasoning is that the plugin reads his personal `chat.db`, the Messages database, and he already knows the phone numbers and emails of the people he would allow. There is no ID-capture problem to solve. According to the skill, pairing has no upside here and a clear downside: every contact who texts this Mac gets an unsolicited auto-reply.

He stays on `allowlist` and runs `/imessage:access allow <handle>` once for each relative.